Eval runs launched by Claude Code in the single-agent-loop-kit support-desk example need to see three things: the virtual environment, a credential and a model id. The runbook handles this by having `claude` started from the terminal where those were set up. The credential is normally `ANTHROPIC_API_KEY`, though any other credential that the Anthropic SDK can find will do, and the Claude model id goes in `KIT_MODEL`:

```bash
export ANTHROPIC_API_KEY=<your key>
export KIT_MODEL=<the Claude model id you use>
claude
```